# Exercise: complete a keyboard-capable desktop driver in the Claude Python SDK

**Task.** `MyDesktop` subclasses the beta class `BetaAbstractComputerToolset20260801` from `anthropic.tools.computer`. Its `__init__` calls `super().__init__(**options)` and stores `display`, your wrapper around the desktop. Add `cursor_position`, `type`, and `key`, then answer the questions.

**Solution.** Input types come from `anthropic.types.beta`. `BetaToolsetCallContext` and the result type come from `anthropic.tools.computer`.

```python
def cursor_position(
    self, context: BetaToolsetCallContext, input: BetaComputerCursorPositionInput
) -> BetaComputerCursorPositionResult:
    x, y = self.display.cursor()
    return BetaComputerCursorPositionResult(x=x, y=y)

def type(self, context: BetaToolsetCallContext, input: BetaComputerTypeInput) -> None:
    self.display.type(input.text)

def key(self, context: BetaToolsetCallContext, input: BetaComputerKeyInput) -> None:
    self.display.press(input.text, input.repeat or 1)
```

**Which line comes first in `close()`?** `super().close()`, so that the desktop isn't closed under a running call.

**What does `screenshot` return?** `BetaScreenshotResult(data=data, media_type="image/png")`, with `data` as a base64 PNG. Claude's coordinates are pixel positions in that image.

**A `left_click` arrives with `input.coordinate` set to `None` and `input.text` set to `"shift"`. What should happen?** Click at the cursor while holding shift, and return nothing. Claude reads "Clicked." An explicit target would be `[x, y]`.

**Must the new tools be enabled?** No. Implemented tools are on by default, and missing ones are sent as disabled. The class takes `configs`, `confirm`, and `tool_configs` (TypeScript: `toolConfigs`), but has no URL policy, file policy, or state report.

**How is the driver started?** Enabled `type` and `key` tools require `confirm`. With `ask_user()` as your own prompt function and `client = Anthropic()`:

```python
with MyDesktop(
    display,
    confirm=lambda context: ask_user(f'Allow the "{context.member}" tool?'),
) as desktop:
    runner = client.beta.messages.tool_runner(
        model="claude-opus-5-6",
        max_tokens=1024,
        tools=[desktop],
        messages=[{"role": "user", "content": "Open the calculator."}],
    )
    for message in runner:
        print(message)
```